**What problem is Anthropic's Enterprise Search plugin actually supposed to fix?**

Its README, in the anthropics/knowledge-work-plugins GitHub repository, frames the problem as time lost to scattered information. According to that README, knowledge workers spend hours every week hunting for things spread across their tools. The answer does exist somewhere: it might sit in a Slack thread, an email chain, a doc or a wiki page. The cost lies in locating it, because a person has to search each tool individually, cross-reference what comes back, and then hope that the right place was checked. Enterprise Search, a plugin designed primarily for Cowork (Anthropic's agentic desktop application) that also works in Claude Code, is Anthropic's response to that tool-by-tool hunt.